**Adaptive scoring in Brand Voice**

Adaptive scoring is the alternative ranking mode of the discover-brand skill in Brand Voice, Tribe AI's plugin for Claude Cowork. It applies when Phase 2 triage produces zero AUTHORITATIVE sources, meaning no official, approved brand documentation turned up. In that situation conversational materials such as call transcripts and operational ones such as templates are the primary brand evidence. The skill instructs Claude to note the switch in the discovery report with this text: "No formal brand guidelines found — scoring adapted to weight conversational and operational sources higher".